MCP 2026-07-28 is the fifth spec release of the Model Context Protocol (MCP), the protocol used to connect AI agents to applications. Anthropic announced on July 28, 2026 that the release had gone live that day. It made three main changes: MCP moved to a stateless core, authorization was hardened, and official extensions graduated. At the time of the announcement, support for the new spec was being rolled out across Claude products.